A platform engineer named Joon wants to restrict several Claude Code features for a team whose requests go through an internal forwarding server. Setting a list of options one by one looks tedious, so he plans to flip a single switch that sounds as if it cuts all optional network traffic.

That switch is `CLAUDE_CODE_DISABLE_NONESSENTIAL_TRAFFIC`, and it isn't a substitute. For sessions behind an LLM gateway, a server that forwards Claude Code requests to a model provider, features are restricted with keys in the managed settings file that administrators distribute to machines. The variable falls short of those keys in three ways:

- It turns off only some of the features.
- It also turns off the auto-updater.
- It leaves WebFetch on.

Joon should set the individual managed keys. Even then, gateway sessions aren't eligible for the HIPAA configuration, and the keys don't cover everything it changes.